Sending 80,000 tokens of input to a Voyage AI contextualized chunk embedding model goes over the cap of 32,000 tokens, counted across all inputs together, unless one option is turned on. With that option, `voyage-context-4` and `voyage-context-3`, both called through `contextualized_embed()`, work under their full 120,000-token limit, which has room for the 80,000. The setting that makes the difference is `enable_auto_chunking`, and it has to be `true`.